Download pages for command-line tools often list separate builds per operating system and architecture. For an agent working on Anthropic-managed infrastructure in Claude Managed Agents (beta), the matching choice is a build for Ubuntu 24.04 LTS on amd64 (x86_64). Those two values are part of the cloud sandbox specification, which applies to `cloud` environments and makes no claim about self-hosted sandboxes running on a developer's own machines.